**I assumed a DELETE on External Storage always wipes it right away. Mine returned a 400 instead. Why?**

That assumption doesn't hold for the Claude API's beta Delete External Storage endpoint (`DELETE /v1/organizations/external_storage/{external_storage_id}`). Immediate deletion requires two things together. First, the storage has to be in one of three situations: pending configuration, available, or active without ever having been attached. Second, no Enterprise Frontier Safeguards workspace policy can list it.

If your storage misses either condition, the endpoint answers with HTTP 400, and the error message tells you what to do next, so read it. Take extra care with `draining` storage, where the 400 can mean your call began a removal that cannot be reversed; fetch the storage and look at `status.removal_started` to find out.